**`Skill <name> is not in this session's skills allowlist`**

This message comes from the Skill tool, the tool through which Claude invokes Agent Skills in a Claude Agent SDK session. The tool returns it when Claude tries to invoke a skill whose name is missing from the list passed in the `skills` option of `query()`. Two fixes are available. You can add the name to the `skills` list, or you can dispatch the skill yourself by sending `/<name>` in a prompt.

```python
from claude_agent_sdk import ClaudeAgentOptions

# Python: add the missing name to the list
options = ClaudeAgentOptions(skills=["pdf", "docx", "security-check"])
```